**Q: When a raw preview frame arrives from the Zoom Video SDK, what does the WinForms wrapper do with it?**

The native class `VideoPreviewHandler` receives it in `onRawDataFrameReceived(YUVRawDataI420* data)`. First it recovers the managed wrapper from its `gcroot` member with `static_cast<ZoomSDKManager^>` and checks that both the handler and the data are non-null. It then passes the Y, U and V buffers plus the stream width and height to `ConvertYUVToBitmap`, and fires the managed event through `OnPreviewVideoReceived(bitmap)`. This is the code from the Zoom plugin's guide in anthropics/knowledge-work-plugins, where `...` marks arguments the guide omits:

```cpp
void onRawDataFrameReceived(YUVRawDataI420* data) override {
    ZoomSDKManager^ handler = static_cast<ZoomSDKManager^>(m_managedHandler);
    if (handler && data) {
        Bitmap^ bitmap = handler->ConvertYUVToBitmap(
            data->GetYBuffer(), data->GetUBuffer(), data->GetVBuffer(),
            data->GetStreamWidth(), data->GetStreamHeight(), ...);
        handler->OnPreviewVideoReceived(bitmap);
    }
}
```